**Troubleshooting Claude Tag: replies in the wrong places, or none at all**

*These entries cover Claude Tag, Claude in Slack, especially when run as an allowlist of approved channels.*

**A mention returns a disabled notice.** Under an allowlist this is expected outside approved channels. The allowlist, recommended where protected health information (PHI) may be present, has `Enable Claude Tag in Slack` off (top of the `General` tab, Claude's access › Channels › Slack), other scopes on `Inherit`, and `Enable Claude Tag in this channel` on only for channels approved as PHI-free.

**It answers in a channel nobody approved.** Look for a workspace or channel that still has its own On setting. On Enterprise, launching setup for a single workspace switches that workspace on. Reset the scope to `Inherit` through the `Use inherited setting` link beneath its enable switch, or through `Claude Tag version` under `Advanced`.

**There is no per-channel switch.** Per-scope switches belong to the Enterprise plan. A Team plan has blocked channel patterns that match on names, and it can't enable HIPAA. On Team, Claude Tag should not be deployed in a workspace where PHI may appear.

**It replied without being mentioned.** This is by design. One Claude is shared by everyone in a channel, and where Claude Tag is on, a mention guarantees a reply without being required for one.

**It won't answer in a channel shared with another company.** In such a Slack Connect channel, check `How should Claude work in channels with guests`. The value, on the channel or inherited, must be `Channel only` (selectable by an Owner or a Claude Tag admin) or `Full access` (Owner only), and access is limited even then. Where a Slack guest is present, Claude Tag is off by default.